**I hashed my PEM file with SHA-256 to compare it with the `fingerprint` on my Claude API tunnel certificate. Am I hashing the right thing?**

Not quite. The `fingerprint` field of a `BetaTunnelCertificate` object, which the Tunnels API uses to describe a CA certificate attached to a tunnel, is the SHA-256 fingerprint of the certificate's DER encoding. You upload PEM text in `ca_certificate_pem`, but the hash is taken over the DER form, so compute yours over the DER-encoded certificate. The value is written in lowercase hex, so lowercase your own result before comparing the strings. The Tunnels API is in research preview, requires the `anthropic-beta: mcp-tunnels-2026-06-22` header, and may change without a deprecation period.